Wanting to see what Claude asked for before any tool executes does not by itself require a hand-written loop. The beta tool runner in the Claude SDKs hands your code the assistant message on every iteration, ahead of tool execution, and lets you step in. Look for these intervention hooks among the SDK's helpers, since no separate API parameters correspond to them.